Gareth leaves his laptop open all night so that a `/loop` in Claude Code can triage new bug reports. It stops whenever the terminal closes, and he wants something that runs with nobody watching.

Session-scoped tasks such as `/loop` fire only while Claude Code is running and idle. For cron-driven automation that has to run unattended, there are three alternatives:

* **Cloud scheduled tasks** run in the cloud on a schedule, via API call, or on GitHub events. The machine can be off, but they work from a fresh clone without local files.
* **GitHub Actions** uses a `schedule` trigger in CI.
* **Desktop scheduled tasks** run locally on your machine. They need no open session and can reach local files, but the machine must be on.

Gareth's triage needs nothing from his laptop, so a cloud scheduled task lets him shut it down.